Pages of unchanging instructions can miss the cache on every Claude API request even though they carry a correct `cache_control` marker. One cause is a value at the top that changes each time. Prompt caching matches from the first byte onward, so volatile text that sits ahead of stable text makes the stable text uncacheable regardless of markers. The typical culprit is a timestamp interpolated into the system prompt header. The fix is an ordering change: remove the timestamp or move it to the very end of the prompt.